**Q: A colleague sent me a custom connector to use with Claude for Excel. It's just another data source, so it's harmless to switch on, right?**

Don't assume so. Claude for M365 (the Excel, PowerPoint, Word, and Outlook add-ins) can use custom connectors, which link external tools to give Claude context beyond your open file or email, but custom connectors can introduce security risks.

Before you enable one, read the support article "Get started with custom connectors using remote MCP" at https://support.claude.com/en/articles/11175166-get-started-with-custom-connectors-using-remote-mcp. It gives guidance on what to consider.

This applies when you sign in directly with your Claude account. If your add-in connects through a third-party platform such as Amazon Bedrock or an LLM gateway, connectors are the MCP servers your admin configures.